An IT lead at a logistics company on the Claude Enterprise plan keeps receiving the same ticket: employees can't reach the reusable task packages that their friends at smaller firms use in Claude.

Those packages are Skills, folders of instructions, scripts, and resources that Claude loads for specialized tasks, and on Enterprise the fix sits at the organization level. An organization Owner needs to make sure that both Code execution and Skills are enabled in Organization settings before individual members can access Skills. Members can't handle the prerequisite themselves, because the Code execution and file creation toggle doesn't appear for them under Settings > Capabilities.

Team plans start differently: the feature is enabled by default at the organization level. Once it is enabled, members see their available Skills under Customize > Skills in the left sidebar.